To bill Claude usage to clients, a marketing agency's developer wrote a small parser that lifts project IDs out of claude.ai links. The agency's projects are the sort that bundle separate chats.

The parser collects the wrong identifier for these. A project that bundles chats is a classic project, and the ID that Claude Enterprise project tag requests need for it starts with `claude_proj_`, as in `claude_proj_01KGp4eZNug9ri4kE35RSppq`. It is not the ID shown in the project's claude.ai URL.

Three places supply it: a CSV export in claude.ai, the Analytics API and the Compliance API. An Enterprise Admin API key needs `read:analytics` to take the Analytics API route. With the right ID, the agency can set project tags, labels such as `cost_code` set to `CC-4410`, through the Admin API, which is in beta for eligible Claude Enterprise organizations.